To search and read a PDF from a Claude conversation, one plugin in the Claude marketplace offers five tools. Searching for exact text is the job of `search_exact_text`. Document information comes from `read_document_information` and page information from `read_page_info`, while `get_page_image` gets an image of a page and `read_text` reads text. The plugin that supplies these tools is Nutrient PDF Editor.